A site reliability engineer has inherited an Anthropic organization that already has a bot identity, one that is missing from her Terraform code. Declaring a new one with the same name would fail, because a duplicate name returns 409.

Importing solves this. The Anthropic Terraform provider (`anthropics/anthropic`, in public beta) supports importing an existing service account, a named non-human identity in the organization, into the `anthropic_service_account` resource by its ID. She writes a resource block with the existing name:

```terraform
resource "anthropic_service_account" "example_service_account" {
  name = "ci-deploy-bot"
}
```

Then she runs the `terraform import` command, replacing the placeholder with the service account's ID:

```shell
terraform import anthropic_service_account.example_service_account '<service_account_id>'
```

The name in the block should match the existing one, since `name` cannot be updated in place and changing it replaces the resource.